**Sizing up a long chat history**

Hiro maintains a language-tutoring app in which some students have chatted for years. He wants to know how many tokens a stored conversation amounts to, but his database keeps each line as a bare string with a speaker column.

The Claude API's `POST /v1/messages/count_tokens` endpoint counts tokens without creating a Message, and it reads the conversation from the `messages` parameter. Every entry must be an object with a `role` and `content`, so Hiro converts each row into one. A single `user` message is enough:

```json
[{"role": "user", "content": "Hello, Claude"}]
```

Multiple `user` and `assistant` messages work too:

```json
[
  {"role": "user", "content": "Hello there."},
  {"role": "assistant", "content": "Hi, I'm Claude. How can I help you?"},
  {"role": "user", "content": "Can you explain LLMs in plain English?"}
]
```

One request is limited to 100,000 messages, so a history longer than that cannot be sent in a single call.